A chemistry teacher generates worksheets from code and needs more than plain text: bold key terms, a highlighted warning, raised and lowered characters for formulas, and a crossed-out wrong answer.

In the `docx` JavaScript library, all of this is set on `TextRun`, the object for a run of characters inside a paragraph. The docx-js.md tutorial in the Resume Generator demo of Anthropic's claude-agent-sdk-demos repository shows the options:

```javascript
new TextRun({ text: "Bold", bold: true }),
new TextRun({ text: "Italic", italics: true }),
new TextRun({ text: "Underlined", underline: { type: UnderlineType.DOUBLE, color: "FF0000" } }),
new TextRun({ text: "Colored", color: "FF0000", size: 28, font: "Arial" }),
new TextRun({ text: "Highlighted", highlight: "yellow" }),
new TextRun({ text: "Strikethrough", strike: true }),
new TextRun({ text: "x2", superScript: true }),
new TextRun({ text: "H2O", subScript: true }),
new TextRun({ text: "SMALL CAPS", smallCaps: true })
```

She notes the exact spellings: `italics` with an s, `strike`, and capital S in `superScript` and `subScript`.